Permissions on the company's encryption key were tightened by mistake at a car-parts marketplace, cutting off the Claude job that writes product descriptions. The permission is back now, new listings work, yet the listings submitted during the gap still have blank descriptions.

This is one of two limits on recovery with customer-managed encryption keys (CMEK). Restoring Anthropic's access to the key, or re-enabling a disabled key, brings back access to the data the key protects. Requests that failed while the key was disabled aren't retried, though, so the marketplace has to find those listings and send their requests again.

The second limit concerns time. Disabling the key doesn't pause retention periods, which keep running while the key is off. The developer's recovery checklist should include resubmitting failed work and shouldn't treat the days without the key as frozen.